**Can the SDK tool runner handle async tools on the Claude API, or do I have to build something?**

You have to write the loop yourself. An async tool is a slow tool call that is answered right away with `status: "running"`, with the real result sent later. The SDK tool runner (beta), which otherwise automates calling the API and executing tools, has no support for this pattern, so use a manual agentic loop.

Its exit condition differs from an ordinary manual loop's. A `stop_reason` of `end_turn` isn't enough to finish while an async call is still running. Keep the loop alive in that situation so that it can deliver the call's result to Claude.